A maintainer's config file already has a line pairing his email with a `User-Agent` setting, and he asks Claude Code to change a timeout in the same block. He expects the change to be blocked, since the replacement text repeats that line, but it goes through.

The privacy mod in Claude Code, which keeps the signed-in account's address from going out as a client's identity, applies its test to Write, Edit and NotebookEdit calls. It reads what is being written, not the path, and looks for the address plus a word that declares who is calling. An Edit is refused only when `new_string` meets the test and `old_string` doesn't. Here both strings meet it, and carrying over a line that the file already holds adds nothing. An Edit whose `old_string` lacked the pairing and whose `new_string` introduced it would be refused.